Players of a text adventure game report odd narration. The developer opens her traces, finds each Claude request, and cannot see what was asked or answered, so she starts logging prompts to a separate file.

The Anthropic SDK's OpenTelemetry tracing can record that text in spans, its trace records of requests. The option `traces.content_mode` defaults to `metadata_only`; the value `content` includes prompts and responses. She can set `ANTHROPIC_OPEN_TELEMETRY_TRACES_CONTENT_MODE=content`, or do it in Python:

```python
client = Anthropic(open_telemetry={"traces": {"content_mode": "content"}})
```

For a streamed request, the span holds the response only when the stream is read with `messages.stream()` in Python. Other SDKs name the option `traces.contentMode` (TypeScript, Java, PHP), `Traces.ContentMode` (C#), `option.WithOpenTelemetryTracesContentMode()` (Go) and `Traces::content_mode()` (Rust).